**The split receipt example in the Claude Cookbook vision notebook**

The receipt example in the Claude Cookbook's vision best-practices notebook (published May 8, 2024; Python SDK code set to `claude-opus-5-5`) illustrates sending multiple images in one prompt. A receipt was divided into two images, and both went into a single Messages API `user` message together with the prompt "Output the name of the restaurant and the total." Claude returned both items: The Breakfast Club as the restaurant and $78.86 as the total.